**Decision guide: which connector control fits your organization (Claude Team and Enterprise plans)**

Connectors let Claude work with outside services such as Slack or Google Drive. Owners have several controls over them, and each answers a different need.

**Members need a service that isn't enabled yet.** An Owner or Primary Owner clicks "Browse connectors," selects the connector and clicks "Add to your team." This makes it available but grants nobody access; every person still authenticates individually.

**You'd rather not have each person authenticate.** Use auto-connect, offered for Team and Enterprise plans on Claude. The connector is authorized one time for the whole organization, and team members inherit access automatically at first login.

**You want members to tell you what they need.** Connector requests let users who can't add connectors select "Request" on a connector's page in the Connectors Directory. Team plans have requests on by default. Enterprise plans have them off until an Owner turns on **Let members request connectors**. Only Owners and Primary Owners can change this setting, and other admins can view it without editing it.

**Claude should read but not write.** Owners on both plans can set action restrictions, for example allowing Claude to view Linear issues while blocking it from creating new ones or changing status. The restriction covers everyone using the connector, and individual users can't override it. It can only narrow access: an allowed write action still requires the person to hold that permission in the connected service.

**Your services shouldn't be linked to outside Claude accounts.** On Enterprise plans only, Owners and Primary Owners can stop services on their verified domains from being connected to Claude accounts outside the organization.